A release manager finds leftover code for an old path on a branch that was already approved, and asks why nobody cleaned it up. The support-desk as-tool example run in Anthropic's single-agent-loop-kit records such a case. On 2026-10-09 the person decided to keep variant `v1`, which calls the `diagnostics` subagent as a tool. Before deciding, they had tasks t01 and t10 rerun at 4 reps each, under the variant names `baseline-t01-t10` and `v1-t01-t10`. At their request, the old delegate route to `diagnostics`, the path by which the router handed it work, was left in the code. The reason was to keep the branch exactly what was scored, commit 52251d4. The branch was not merged to `main`.